**Which thinking type works on Claude Sonnet 5.5**

Letting the model choose how much to think on each request is the one mode of extended thinking available on current models like Claude Sonnet 5.5 (`claude-sonnet-5-5`). Setting a manual token budget, the legacy approach, is refused with a 400 error. The Claude Cookbook's extended thinking notebook states that these models take a single value for the `type` field of the Messages API `thinking` parameter, and that value is `"adaptive"`. The two forms in Python:

```python
thinking={"type": "enabled", "budget_tokens": 1024}  # rejected
thinking={"type": "adaptive"}                        # accepted
```